An engineer on a freight-tracking dashboard keeps `ANTHROPIC_API_KEY` exported because several older scripts read it directly. He now wants one command of `ant`, Anthropic's CLI for the Claude API, to run under his browser login, and he doesn't want to break those scripts for the rest of the terminal session.

His browser login is stored as a profile, the saved settings and tokens created by `ant auth login`. An exported `ANTHROPIC_API_KEY` or `ANTHROPIC_AUTH_TOKEN` outranks profiles (from `ant` 2.17.0, all but one passed with `--profile`). The way to reach the profile is to unset the variable, and `env -u` does that for a single command:

```sh
env -u ANTHROPIC_API_KEY -u ANTHROPIC_AUTH_TOKEN ant models list
```

Both variables are removed for that one call, so neither can override the profile. Running `ant auth status` behind the same `env -u` prefix shows which credential source wins.